# Timeline of one session in the claude-quickstarts Docker demo

This sequence follows a managed-agent session through the self-hosted Docker demo in Anthropic's claude-quickstarts repository.

**Startup.** `start.sh` builds the image and execs `ant beta:worker poll --on-work on-work.sh`, taking the environment ID from `claude-lock.json` and the environment key from `.env`.

**Claim.** When the poller claims a work item, `on-work.sh` runs once for it and starts an attached `--rm` container for that session. The log shows `[on-work] session=sesn_... (starting)`. Any flags in `SANDBOX_DOCKER_RUN_ARGS`, such as resource limits or networks, are added to the `docker run` command.

**Work.** Inside the container, `ant beta:worker run` fetches the agent's skills, serves `bash`, `read`, `write`, `edit`, `glob` and `grep`, and heartbeats the work-item lease. Throughout this phase the poller is occupied. The `ant` CLI stops a work item the moment its `--on-work` script returns, which is why `on-work.sh` stays attached until the container exits and why one poller handles one session at a time. Concurrent sessions need `./start.sh` running in more terminals or on more hosts, and the environment, being a queue, spreads sessions among them.

**Idle.** The container exits 60 seconds after the session idles, having logged `session idle after end_turn; stopping`.

**Resume.** A further message sent with `ant beta:sessions:events send` is picked up by a new container. It sees the same `/workspace`, because that directory lives on a per-session volume named `shs-ws-<session_id>`.

**Cleanup.** Once a session is dead, remove its volume with `docker volume rm`.